**Q: I'm new to the claude-for-manufacturing plugin. What is the "consolidated dataset" contract, and which skills touch it?**

It is a handoff contract in the GitHub repository anthropics/claude-plugins-official, at contract version 6, that defines the working file the `data-consolidate` skill emits. Every data-dependent skill in the plugin consumes that file as its default source, though not its only one, and it is also the mapping target for `custom-connector`. The file appears in two of the plugin's chains of skills: step 2 of chain 1, RFQ to quote, and step 1 of chain 3, Morning plant pulse. The contract spells out the tabs and columns so that the skill producing the data and the skills reading it cannot invent two different shapes.